**Google Cloud credential file types for the self-hosted Agent Proxy**

The credential file that `GOOGLE_APPLICATION_CREDENTIALS` points to for Claude Code's self-hosted Agent Proxy can be one of three kinds: a service account key, Workload Identity Federation, or service account impersonation whose source is one of the other two. With federation, the token must come from a file or from a URL on a loopback or link-local IP address. The proxy refuses AWS, executable, and certificate sources.